Two engineers reviewing a pull request for a wine-pairing assistant disagree about where tracing settings belong: one put them where the client is built, the other on the request. Both places exist in the Anthropic TypeScript SDK, under the same `openTelemetry` name, and they carry different settings.

On the `new Anthropic({...})` constructor, `openTelemetry` configures the client. It is either an object with `tracerProvider` and `traces`, or `false`. In the request options of a single call, it holds per-call settings such as `conversationId`.

```typescript
const client = new Anthropic({
  openTelemetry: { tracerProvider: provider, traces: { contentMode: "content" } },
});

const message = await client.messages.create(
  { model: "claude-opus-5-6", max_tokens: 1024, messages: [{ role: "user", content: "Pair a wine with risotto" }] },
  { openTelemetry: { conversationId: "conv_42" } },
);
```

In this code `provider` is an OpenTelemetry `TracerProvider`, and the second argument to `create` is the request options object.